Construction requirements are what the eval health checks become when a new eval for a Claude API application is being written. The runner, the grader and the case set should each satisfy the checks by default, as built, without waiting for someone to flag a problem. For an eval that already exists, the same checks play a different role: they form a verification pass, completed before anything is built on top of that eval.